Look in the Claude Desktop sidebar for conversations copied from the Claude for Government web app, and look under **Projects** for the projects that came across. Before you get there, the dialog lists what arrived, and you finish by clicking **Done**. Checking these results is the last step of the Claude for Government Web import.